# Annotated code: sorting the outcome of `setMcpServers()` (TypeScript Agent SDK)

After `setMcpServers()` resolves, newly added stdio, HTTP and SSE MCP servers have either connected or failed, and the tools of the connected ones can be used on the next turn. The result, `McpSetServersResult`, is `{ added: string[]; removed: string[]; errors: Record<string, string> }`. This function reports on it:

```typescript
function report(result: McpSetServersResult) {
  for (const name of result.added) {
    if (!(name in result.errors)) console.log(`${name}: added, no error`);
  }
  for (const [name, text] of Object.entries(result.errors)) {
    if (text.startsWith("Blocked by enterprise")) {
      console.log(`${name}: refused by policy: ${text}`);
    } else {
      console.log(`${name}: ${text}`);
    }
  }
}
```

**Why the first loop checks `errors`.** Presence in `added` means that Claude Code added or replaced the server, and says nothing about whether it connected. A failed server is in both places, with a `failed` row in `mcpServerStatus()`.

**Why the second loop walks `errors` on its own.** Some failing names never appear in `added`. Before Claude Code v2.1.257, a server whose connection attempt threw was one of them.

**What the prefix test catches.** Two messages start with `Blocked by enterprise`, and both mean that policy refused the server:

| Message | In `added`? | Next step |
| :- | :- | :- |
| `Blocked by enterprise policy (allowedMcpServers/deniedMcpServers)` | No | Edit the settings file if it is loaded through `settingSources`; ask administrators if the list is in managed settings |
| `Blocked by enterprise managed policy` | Yes, with a `failed` row in `mcpServerStatus()` | Ask an administrator which policy blocks it |

The first message arises when a `deniedMcpServers` entry matches the server, or when an `allowedMcpServers` list is set and omits it.